**Q: I connected GitHub to claude.ai ages ago in my other Claude organization, so I assumed I was set to submit a plugin from my company's organization too. Doesn't the connection follow my account?**

It doesn't. The developer portal for Anthropic's directory, at claude.ai/directory/manage, uses the GitHub account you connected to claude.ai in the organization you're submitting from. A GitHub connection made in another Claude organization doesn't carry over. To submit from your company's organization, connect GitHub in that organization. The portal then asks GitHub whether that connected account can push to the plugin's repository. If the connection is missing there, the portal stops the action and shows **GitHub isn’t connected for this Claude organization**.